**Q: I fixed a history edit, re-ran the replay probe, and the dropped thinking count is identical. Time to revert?**

Don't revert on that evidence. On Claude API models with preserved thinking, such as Claude Fable 5.1, any remaining edit on a conversation's first-break pair (the requests where the break first appears) keeps the drop count where it was. The probe, which replays conversations and counts dropped `thinking` blocks, will therefore show the same breaks after one correct fix if other edits remain.

Run `prefix_diff.py` on that pair instead. It prints one attribution line per edit, and your fix's line should have vanished. Save the probe's end-to-end re-measure for the point when all the lines on that pair have been cleared.